"Comprehensive over brief, specific over generic" is the pair of quality principles Claude is asked to absorb when preparing a protocol foundation. Alongside them come the NIH structure for Sections 1-6, targets for how deep the content should go, guidelines for formatting tables, and wording that fits the intervention, whether device or drug. The instruction also requires reading the chosen protocol template from start to finish. It appears in the Step 2 Clinical Protocol Foundation subskill of the clinical-trial-protocol skill, a Claude Code skill in anthropics/healthcare.